Engineering director Beatriz approved Anthropic's coding tool for her developers last quarter. Her budget review now asks how many people have picked it up. So far her method has been a show of hands in stand-ups and a survey that a third of the team answered.

Claude Code can be used with a Team or Enterprise plan, so it can be configured and deployed under the organization's plan. Claude Code Usage Analytics then lets administrators track adoption and usage across the organization, which replaces the survey. Beatriz should ask her administrator to pull those analytics for the review. If adoption turns out to be low in some groups, Claude Academy has a self-paced course on Claude Code workflows called Claude Code in Action that she can share.